Sourcing deals is handled by `deal-sourcing`, and screening inbound deals by `deal-screening`. Due diligence is split between `dd-checklist` for checklists and `dd-meeting-prep` for meetings, while investment committee memos come from `ic-memo` and a portfolio scan for AI opportunities comes from `ai-readiness`. All six are skills included in Private Equity, a plugin in the Claude marketplace on claude.com.